After a user authorizes access through OAuth, an agent running in the cloud still has to keep those tokens and use them again for its Model Context Protocol (MCP) connections. Claude Managed Agents handles this without the developer building a secret store or passing tokens on every call: the platform supplies the correct credentials to each MCP connection and keeps them refreshed. The feature is called vaults, and using one means registering the user's tokens a single time and giving the vault's ID when a session is created.